**Q: We already have an agent loop on the Messages API. What do we change in our requests to start sending only the new messages?**

Add the `thread` parameter to your Messages API requests, which is how you use Anthropic's message threads feature. The first request includes the full conversation, and that request starts a thread. Every request after it includes two things: the new messages and the ID of the previous response. Your loop therefore has to keep the ID of each response so that it can pass it on the next turn. Anthropic announced message threads in public beta on November 2, 2026, and points developers to its documentation to get started.